Before asking Claude or another AI about careers, a student gives it context and a role. The context is their academic background plus whatever work experience they have. The role is to help them research and reflect on options, with a clear statement that the student, not the AI, will work out what fits. These opening moves are called "Setting up the conversation" in "AI in career planning," a lesson in Claude Academy's AI Fluency for Students course.